A university IT help desk found that its main assistant, newly able to look up student accounts, had begun answering billing questions that used to go to the billing specialist. The technician wants it either to stop or to do the job properly. Anthropic's single-agent-loop-kit gives two fixes for this situation, which arises after a fold, when a subagent has been turned into a skill and tools inside the main agent. One is to say in the tool description what the tool does not cover. The other is to fold or merge the neighbouring subagent next. Both address the cause the kit identifies: with a lookup in hand, the main agent can answer from less than the subagent would have gathered. Whichever fix the technician picks, the kit says to do it as its own variant, a separately scored run of the eval.